**We're moving our live Linked billing app to a new homepage. Should I expect to prove just the new domain?**

Plan for possibly more than one. On a live Linked billing app (Claude Platform OAuth, in beta), the Claude Console asks for domain proof only when you change the homepage or a redirect URI. It then checks every domain of the app, including ones you didn't touch, and names each one that no proven domain of your organization covers. You prove them one at a time with a DNS TXT record. Local redirect URIs, such as `localhost`, aren't checked. After a change like this, redirect URIs can sit on domains other than the homepage's, as long as your organization proves each one. With invoiced billing, no domain check follows a change.